**Troubleshooting: an integration was chosen where a Messages API client was needed**

**What you see.** A project reaches Claude through OpenAI SDK compatibility or through the Apple Foundation Models package. A new task calls for working with the Messages API directly, and the code in place is written against a different interface.

**Why it happens.** Both belong to the group that Anthropic calls libraries and integrations. These are packages and compatibility layers that present Claude through some other framework's API surface instead of the Messages API itself. OpenAI SDK compatibility lets you use Claude through the OpenAI SDK surface. Apple Foundation Models is a Swift package for Apple's `LanguageModelSession` API. Neither one is a general-purpose Messages API client.

**What to do.** Use an Anthropic client SDK for the new task, because the client SDKs are the general-purpose Messages API clients. They exist for Python, TypeScript, C#, Go, Java, PHP, Ruby, and Rust, with Rust in beta. Swift is not one of the eight languages.

**What the client SDK brings.** Whichever language you pick, the SDK has idiomatic interfaces and type safety. Four capabilities are built in: streaming, retries, error handling, and OpenTelemetry tracing. The same SDK also covers Claude Managed Agents, which runs agents in Anthropic's managed infrastructure.

**One limit to check.** If the new task involves the Admin API, verify the specific operation first. The client SDKs cover most of the Admin API, not all of it.